An investment banking analyst changed an assumption late at night and did not notice that assets no longer matched liabilities plus equity. He wants the spreadsheet to make such a mismatch visible.

The 3-statement-model skill in Anthropic's anthropics/financial-services repository places a Balance Sheet check row below Total Liabilities and Equity. A non-zero value there is an error and displays in red. When the sheet balances and the check equals 0, the value displays in black or standard formatting.

The skill's formatting reference offers two ways to implement this. One is a custom number format:

```
[Red][<>0]0.00;[Red][<>0](0.00);0.00
```

The other is Excel conditional formatting with the rule "Cell Value ≠ 0" set to red font. The analyst applies either one across the check row.